**As I understand it, automating through the vendor's screens is a last resort in the build-connector skill. Correct?**

Correct. The build-connector skill in Anthropic's Small Business plugin ranks the screen-level workaround fourth of four paths, for when everything else failed and the need is real. It calls the approach fragile by nature, because it breaks whenever the vendor changes its interface, which vendors do without warning. The skill considers it appropriate only when these conditions hold:

- The data genuinely cannot be reached another way.
- The need is significant enough to justify the maintenance.
- The owner understands it will break, and roughly how often.